Fable, Sonnet and Haiku are the Claude families that Claude Platform on AWS offers alongside Claude Opus. Claude Fable 5.2, 5.1 and 5 are requested as `claude-fable-5-2`, `claude-fable-5-1` and `claude-fable-5`. Claude Sonnet 5.6, 5.5, 5 and 4.6 are `claude-sonnet-5-6`, `claude-sonnet-5-5`, `claude-sonnet-5` and `claude-sonnet-4-6`. Claude Haiku 5.5 and 4.5 are `claude-haiku-5-5` and `claude-haiku-4-5`.